`resource_details.id` on an Access Transparency record holds the message ID, and it is the fallback for identifying a customer. A platform offering Enterprise Frontier Safeguards (EFS) first reads the record's `user_profile_id`. Only when that field is absent does it take `resource_details.id` and match it against its own log of message IDs. Some records carry neither field, and such a record doesn't name a customer.